**Create tunnel in claude.ai**

**Create tunnel**, found in claude.ai under **Organization settings > Tunnels**, is how an Owner makes a new MCP tunnel for Claude Enterprise. The Owner enters a name, which can't be changed later. The tunnel has a **Tunnel ID** that starts with `tnl_` and a **Domain** that looks like `abc123.tunnel.anthropic.com`. The Owner copies both values and gives them to the engineer, and sends the tunnel's tokens through the organization's secrets manager.